**Worked Example: A Truncated Preview in Claude Managed Agents**

A client of a Claude Managed Agents session (beta) wants to render an answer as it is generated. It follows stream-first ordering: it opens the session's event stream with `event_deltas[]` set to `agent.message`, and only then sends the user message. The order matters because the stream has no replay of past events or current state. Had the client sent first, early events such as a fast status transition would have skipped the stream and been readable only by listing the session's events.

The preview begins:

```json
{"type": "event_start", "event": {"type": "agent.message", "id": "sevt_01abc..."}}
{"type": "event_delta", "event_id": "sevt_01abc...", "delta": {"type": "content_delta", "index": 0, "content": {"type": "text", "text": "Here is the summary"}}}
```

On `event_start` the client creates an empty entry. It needs no logic for a repeated start, as a connection announces each `event_id` at most once. The delta's text is appended under the key `("sevt_01abc...", 0)`.

Suppose the server is under load and sheds the remaining deltas. The screen stays at "Here is the summary". That text is still trustworthy as an opening: deltas concatenated in arrival order under one key always match the start of `content[0].text` in the buffered event, though possibly not all of it.

The buffered `agent.message` with the same `id` then arrives with the full answer. The client discards its preview and renders the message. Nothing further for that `id` will come on this connection, because the buffered event is delivered last.

Had the network dropped instead, the lost deltas could not be fetched again. The client would reopen the stream and fetch event history, which returns a buffered message emitted during the gap.